Bringing your own certificates to an MCP tunnel in Claude Enterprise puts two items under Anthropic's requirements: the certificate authority (CA) that you upload, and any server certificate that you issue from that CA. The upload step is not a complete test. A CA can be accepted and still miss one of the requirements, so check each server certificate issued from it as well.